**Is downtime unavoidable when a Claude Enterprise MCP tunnel lives on just one Docker Compose machine? I assumed zero-gap rollouts needed Kubernetes.**

It can be avoided. A single host keeps serving if you launch a second Compose project from the same directory and stop the first project only after the second is working. Four conditions must all hold:

- The tunnel is under its tunnel client limit.
- `docker-compose.yaml` defines no service besides `setup`, `mcp-proxy` and `tunnel-client`.
- That file has no `name`, `networks`, `ports`, `container_name` or named volume.
- Your MCP servers aren't on the first project's Docker network.

If even one fails, deploy with a gap: the host takes no new requests until open calls end and the new tunnel client connects.